**We wrap every Claude tool in a helper that fills in name, description and schema. OK to run bash through it?**

Bypass the helper for this one. The Claude API bash tool is Anthropic-defined and schema-less, which means you declare it by `type` and `name` only:

```json
{"type": "bash_20250124", "name": "bash"}
```

Its input schema is built into the model and cannot be modified, so do not pass an `input_schema`. If your helper emits an ordinary custom definition that happens to be named `"bash"`, you get a user-defined tool without the built-in behavior. Execution is still your job with the built-in declaration: Claude returns a `tool_use` block, and your code runs the untrusted command in an isolated environment and replies with a `tool_result`.